The social studies reference of Anthropic's `k12-lesson-differentiation` skill tells Claude, under rule R6, "Do not announce scaffold removals to students." A scaffold is a support such as an annotation frame or a graphic organizer. If one appears in Task 1 but not in Task 3, the worksheet leaves it out with no label, aside or comment. The reference gives two examples of wording to avoid: "(No annotation frame this time)" and "Try it without the organizer."